Priya, a backend engineer at a logistics company, is about to write her first script that works with her team's tunnels on the Claude Platform. Her lead asks two things before approving it: does the request need anything special, and how stable is the interface?

The script will call the Claude Tunnels API, whose endpoints sit under `/v1/tunnels`. It requires a beta header. The `anthropic-beta` header is where a request names a beta feature, and for tunnels the name is `mcp-tunnels-2026-06-22`:

```http
GET /v1/tunnels
anthropic-beta: mcp-tunnels-2026-06-22
```

On stability, Anthropic states that the Tunnels API is in research preview and may change without a deprecation period. Priya tells her lead that they can't count on a transition window before a change, and she puts the header and paths in one module so they are easy to update.